**Retiring a desktop before resale**

A boat-building yard is selling an old design workstation. The developer who maintains its equipment checklist plans to cover the Claude portion with one step: log the designer out everywhere.

That step is `POST /v1/organizations/users/{user_id}/sign_out`, the beta Claude Enterprise Admin API endpoint that needs the `write:members` scope. It ends sessions, trusted devices, and this organization's OAuth tokens, but three items on his list are untouched:

- **Stored data:** Whatever is already on the workstation, or any other device, isn't deleted.
- **Cowork links:** A computer linked to Cowork stays linked.
- **API keys:** They keep working, including any Admin API keys that the designer created.

His checklist needs separate lines for each. For an Enterprise Admin API key, the action is deletion in the **Keys** section of the API settings page in claude.ai.